Progress-update `thinking` blocks carry the text that Claude Fable 5.2 writes between tool calls, with at most one block ahead of each call. Claude Opus 5 returns such text in `text` blocks. An interface that displays it has two `thinking.display` values to choose from on Claude Fable 5.2: `"updates"` (beta) delivers the progress updates as text and keeps reasoning hidden, and `"summarized"` delivers both. With either value, render the non-empty `thinking` blocks found between `tool_use` blocks.